**Q: Does the Starting Position Snapshot come up again near the end of Claude Academy's AI Fluency for Creative Work course?**

Yes. The reflection in the lesson "Putting It All Together" sends you back to your Starting Position Snapshot and asks two things. First, you note what has changed in your stance and what has stayed the same. Second, you take the concern named there and judge how your personal AI use policy handles it. The reflection offers three possibilities: the policy answered the concern, managed it, or drew a line for it.